**What goes in place of `<bundle-id>` for Terminal and iTerm2?**

*I switch between Apple's Terminal and iTerm2 on my Mac. To fix Claude Code voice dictation I was told to run `tccutil reset Microphone <bundle-id>`, but I have no idea what a bundle ID is or what to type.*

A bundle ID is the identifier of the app whose permission you are resetting. The built-in Terminal is `com.apple.Terminal`, and iTerm2 is `com.googlecode.iterm2`. Use the line for the terminal where you run Claude Code:

```
# Built-in Terminal
tccutil reset Microphone com.apple.Terminal

# iTerm2
tccutil reset Microphone com.googlecode.iterm2
```

Afterward, quit that terminal with Cmd+Q, reopen it, start Claude Code, and run `/voice` so macOS asks for microphone access again.